**Q: Is the resumption token optional? I use Resumable Messages with Claude's web search tool and figured I could skip it when a search turn pauses.**

Include it. A long-running web search turn on the Claude API can stop with `stop_reason: "pause_turn"`. When the request enables Resumable Messages, which are in beta, the way to continue that paused response is with its resumption token. A continuation request that enables Resumable Messages but carries no token can return a 400 error.

Resuming by token also changes how the search cap works: `max_uses` then applies to each request rather than to the whole turn, so the turn can make more than `max_uses` calls in total.